**Q: From what I remember of Anthropic's theme-factory skill, Sunset Boulevard uses one DejaVu font for headers and a different DejaVu font for body copy. Is that correct?**

Yes. Sunset Boulevard sets headers in DejaVu Serif Bold and body text in DejaVu Sans. The theme belongs to the theme-factory skill in Anthropic's anthropics/skills GitHub repository, and its file, `skills/theme-factory/themes/sunset-boulevard.md`, gives the typography as follows:

```markdown
## Typography

- **Headers**: DejaVu Serif Bold
- **Body Text**: DejaVu Sans
```

These are the only two fonts the theme names. They accompany a palette of Burnt Orange, Coral, Warm Sand and Deep Purple, in which Deep Purple (`#264653`) is the color for dark contrast and text.